**In the review-reputation sample report, Dana R. tops the quiet-customer list purely because she spent the most, doesn't she?**

That is mistaken, although she did spend the most, at USD 9,140. The example report for the review-reputation skill, in the small-business plugin of Anthropic's knowledge-work-plugins repository, says "Dana is first regardless of value." She told Okonkwo Mechanical what was wrong, in a one-star Google review on Jul 12 about a nine-day wait for a part, and then stopped. Her normal gap between jobs is 3 months and her current gap is 7. The report calls that pairing, a customer who says what went wrong and then stops buying, the clearest churn signal in the data, and it is the reason given for placing her first.